A freelance developer who works in Claude Code is thinking about adding a deployment plugin before he ships a client's booking site. He wants to know what it actually installs, and whether he will be able to watch a release while it runs.

The Claude marketplace listing for the Nimbus Land plugin names three parts. The first is the Nimbus Land connector. The second is a skill whose job is to tell Claude how to use that connector. The third appears in Claude Code: a card that shows each deploy as it happens, which answers his second question. By the listing's account, saying "Deploy this to Nimbus Land" has Claude put the project online and then check, debug and configure it, and in Claude Code the card displays that deploy while it is in progress.